**The `hooks` option in the Claude Agent SDK**

`hooks` is the agent option that configures hooks, which are callbacks that run on agent events. It is a field of `ClaudeAgentOptions` in Python, where it is a dictionary, and of the `options` object in TypeScript, where it is an object. Its keys are event names such as `'PreToolUse'`, `'PostToolUse'` and `'Stop'`. Its values are arrays of matchers, each holding an optional filter pattern and your callback functions. In this Python example, `my_callback` is an already defined callback:

```python
options = ClaudeAgentOptions(
    hooks={"PreToolUse": [HookMatcher(matcher="Bash", hooks=[my_callback])]}
)
```